Halfway through a long data cleanup job, an analyst at a bike-share operator spots a mistake in the agent's written procedure. He pushes a fix to GitHub and is surprised that the running job doesn't pick it up.

This is expected in Claude Managed Agents (beta). The procedure is a repository skill, a folder with a `SKILL.md` file under the root `.claude/skills` directory of a repository mounted through a `github_repository` resource in a cloud sandbox. The scan for these skills runs once, when the session starts, and commits pushed mid-session are not picked up.

To load the updated skill, he starts a new session that mounts the repository. The fix must be in the state that gets checked out: the `checkout` branch or commit if the resource sets one, otherwise the default branch.